# Four mistaken beliefs about Enterprise Admin API keys

An Enterprise Admin API key is the credential that a program uses to manage or report on a Claude Enterprise organization through APIs such as the Admin API. Its scopes are the permissions selected when the key is created. Each belief below leads to a mistake when a key is replaced.

**"An old key will lapse if we stop using it."** Enterprise Admin API keys never expire. Retirement takes action: put a new key in its place, then delete the old one on the API settings page in claude.ai.

**"We can edit the key to grant one more scope."** A key created in claude.ai can't gain a scope afterward. When a program needs an additional scope, create another key that carries the complete list, move the program to it, check its calls, and delete the earlier key.

**"Delete first, so that two keys never overlap."** The order runs the other way. Deletion closes the procedure, and it waits until the new key exists and the program's calls succeed with that key.

**"A fresh key from claude.ai reaches whatever the old one reached."** This is false when the old key also reads other organizations. Existing keys from claude.ai or the Claude Console that work across all organizations keep that access, but a key that you create in claude.ai covers your own organization only. A replacement that spans organizations comes from the API keys page of admin.claude.com (https://admin.claude.com/api-keys), under **Identity and access**. That route is open only if your parent organization is enrolled in Centralized Management and includes a Claude Enterprise organization. If those conditions aren't met, create a separate key in each organization.